Problems next to a requested edit got mentioned and left in place, and new code went on top of the structure already present. That was the tendency Anthropic observed when testing Claude Fable 5.2 on small coding tasks with prompts that were silent about who owns the code. The finding is tied to those conditions: small tasks and no ownership statement. It is the reason a coding prompt's wording about code ownership matters on Claude Fable 5.2.